# Anatomy of a member listing in the Claude Enterprise Admin API

A member listing is the simplest read the Admin API offers a Claude Enterprise (claude.ai) organization. With the Admin API key stored in the `ANTHROPIC_API_KEY` environment variable, the Python SDK attaches that key and the `anthropic-version` header, which every request needs:

```python
import anthropic

client = anthropic.Anthropic()

users = client.organization.users.list(limit=20)

for user in users:
    print(f"{user.id}: {user.email} ({user.role})")
```

Members arrive newest first. One page of the underlying response looks like this:

```json
{
  "data": [
    {
      "type": "user",
      "id": "user_01AbCdEfGhIjKlMnOpQrSt",
      "email": "jane@example.com",
      "name": "Jane Smith",
      "role": "user",
      "added_at": "2026-06-12T09:14:03Z"
    }
  ],
  "has_more": false,
  "first_id": "user_01AbCdEfGhIjKlMnOpQrSt",
  "last_id": "user_01AbCdEfGhIjKlMnOpQrSt"
}
```

**The records.** Each object in `data` describes one person through `type`, `id`, `email`, `name`, `role` and `added_at`. The word `user` appears twice in the sample, once as the object's `type` and once as Jane's organization role.

**The role.** A member holds exactly one organization role, and a read reports it as one of five strings. `user` marks a standard member. `managed` marks someone whose permissions come from the custom roles attached to their groups. `owner` is an organization owner, `membership_admin` can manage the organization's members, and `primary_owner` belongs to exactly one person.

**The envelope.** The top-level `has_more`, `first_id` and `last_id` fields drive ID-based pagination, which member and invite lists share. A request takes `limit`, which defaults to 20 and tops out at 1,000, and no more than one of `before_id` or `after_id`. A client paging by hand uses the `first_id` and `last_id` of each response to ask for the neighboring page and stops once `has_more` is `false`, as it already is in this single-member sample.